On Monday, a developer at a health insurer finds that he can no longer start a Claude Code cloud session or use Claude Code Remote Control, and he asks whether the change can be rolled back.

His Claude Enterprise organization has HIPAA enabled, and its Primary Owner has just applied the HIPAA configuration for Claude Code and Cowork. After that step, the Business Associate Agreement (BAA) covers Claude Code (local mode), which is the terminal and the Code tab of Claude Desktop, and Cowork (local mode), which is Cowork in Claude Desktop. Cloud features such as Claude Code cloud sessions, Claude Code Remote Control, and Cowork in the cloud aren't available. The Primary Owner can't remove the configuration, so the developer should move his work to the terminal or the Code tab.